Moving to a new Compose directory during an upgrade means bringing along the key used to sign agent tokens, if your self-hosted Claude Managed Agents deployment on Docker Compose uses agent identity. That key lives in a directory called `agent-identity`. Use `cp -a` for the copy (a root-owned directory also calls for `sudo`), and afterwards repeat your `volumes:` change in the `docker-compose.yml` of the new release.